**Limited instructions, shown by a meeting recap**

Limited instructions are one route to the non-promptable classification on Claude Platform. The term applies when end customers, the customers of your product, do no more than click a button, pick an option, or supply content, and you are the only one who writes the instructions to Claude. A meeting recap fits: you write the instructions, and people receive a summary. Because the instruction side is limited, the recap is non-promptable. The limit counts only if your product enforces it.